Creating the agent and its sandboxed environment no longer goes through `bun run setup`, which was removed when Anthropic's Slack example for Claude Managed Agents moved from claude-cookbooks to claude-quickstarts. The job now falls to a shell script together with the `ant` command-line tool, and the definitions are kept in YAML:

```
agents/slack-assistant/*.yaml   # agent and environment definitions
./agents/setup.sh               # creates them, with the ant CLI
```

This layout belongs to the claude-quickstarts version of the Slack × Claude Managed Agents app.